`pause_turn` is a Claude API stop reason that can appear when the server-side loop running server tools pauses on a long turn. Such a response may end with a `server_tool_use` block, a call to an Anthropic-run tool, that has not executed yet. It never leaves a client `tool_use` block waiting for your code. Because you owe no tool results, you continue by re-sending the assistant content as-is.